Up to about 50% off the cost of the human tasks that some agents cover, before any heavy optimization, was one figure recorded as of July 2026 by Brandon Fuller and his team. The same tally showed roughly 310 employees in every department using Claude in their daily work and 50+ production agents built on Claude Managed Agents. Fuller is CTO of ABC Legal, the U.S. legal document delivery company, and the numbers appear in Anthropic's customer story of August 17, 2026.